Priya runs IT for a logistics company that pays for Claude on a Team plan. Colleagues in Slack keep asking whether Claude could answer their questions about one of the company's GitHub repositories, and she has held off because she does not want an assistant in a chat channel altering the code.

Anthropic's changelog entry of December 7, 2026 addresses her concern. It announced that Claude Tag supports read-only GitHub access: admins on Team and Enterprise plans can let people in Slack ask Claude about a GitHub repository without letting Claude change it. Because Priya is an admin on a Team plan, her organization qualifies. She can give Claude Tag read-only access to the repository, and her colleagues can then put their questions about it to Claude in Slack.